Analysts at Omar Haddad's consultancy complain that Claude Desktop asks them to log in again in the middle of long working sessions. He would like to fix that without issuing longer-lived access tokens.

His server uses Claude Desktop's device-code bootstrap mode, in which the configuration server is also the authorization server. When `inferenceGatewayBaseUrl` shares the `bootstrapUrl` origin, so the sign-in also serves inference, the server may return a `refresh_token`, optionally with `refresh_token_expires_in` in seconds. As the access token nears expiry during use, the app renews it with an RFC 6749 `grant_type=refresh_token` POST to `token_endpoint` and does not interrupt the user.

Launch is an exception: if the access token has already expired, the configuration fetch still asks for a sign-in. When Omar wants to revoke a refresh token and force a fresh sign-in, his server answers `400` with `{"error":"invalid_grant"}`.